**Is it true that Cox Communications weighs an AI vendor's values when deciding whom to work with?**

Yes, according to its president. Mark Greatrex said in Anthropic's June 25, 2026 Q&A that he has become much more discerning about the values of the LLM (large language model) partners Cox Communications works with. When he looks at the companies under consideration, he asks who is going to shape and steer a path to the responsible use of AI, and in his view "Anthropic comes to the fore." Greatrex said this matters enormously to Cox as a family-owned business focused on doing good, and that he leans toward partners where he sees values alignment.